**My `admin` profile in `ant` was first created while I was pointed at a proxy. Is clearing the environment variable enough to route around it now?**

Not on its own, because an existing Anthropic CLI profile keeps the base URL of its first login. Two steps keep a privileged token, such as one carrying `org:admin`, away from a proxy or gateway.

First, after logging in, reset the URL stored on the profile:

```sh
ant profile set base_url https://api.anthropic.com --profile admin
```

Second, while `ANTHROPIC_BASE_URL` names the proxy or gateway, start every command on that profile with the variable removed:

```sh
env -u ANTHROPIC_BASE_URL ant --profile admin models list
```